**Compaction vs. context editing?**

*Same thing under two names? Claude API.*

They are different features, and the difference is summarizing versus clearing. Compaction replaces the older turns of a conversation with a summary that Claude writes on the server. It comes in two beta kinds: on demand, triggered by your request, and at a token threshold, triggered by the API. Context editing clears old tool results or old thinking blocks by rule instead of summarizing them.

As an example, take an agent that has read dozens of log files through tool calls. If you want those old results cleared according to a rule, use context editing. If you want the earlier part of the conversation condensed into a summary that later turns can build on, use compaction.